Rafael develops a desktop chat app that connects a language model to outside tool servers. Whenever anything goes wrong, his app shows a red banner to the user and hides the failure from the model. A simple mistake such as a badly formatted date ends the task.

His app is a client in the Model Context Protocol (MCP), and specification version 2026-07-28 distinguishes two kinds of failure. Tool execution errors arrive in a tool result with `isError: true` and contain actionable feedback. Clients SHOULD provide these to language models to enable self-correction.

Protocol errors arrive as standard JSON-RPC errors and cover unknown tools, malformed requests and server errors. Clients MAY provide these to language models, though they are less likely to result in successful recovery.

Rafael changes his app to pass every `isError: true` result to the model. Forwarding JSON-RPC errors is left to his choice.